A laundromat chain's machine-status agent routes simple lookups to claude-haiku-5-5 and harder jobs to claude-sonnet-5-6. A new task requires opening the equipment vendor's web dashboard and clicking through it. Can both routes stay as they are?

Yes. Claude Platform's browser use tool supports both models. Across the Opus, Sonnet, and Haiku families, the supported IDs are:

- Opus: claude-opus-5-6, claude-opus-5-5, claude-opus-5, claude-opus-4-8
- Sonnet: claude-sonnet-5-6, claude-sonnet-5-5, claude-sonnet-5
- Haiku: claude-haiku-5-5

The tool entry is the same on either route. In the Python SDK:

```python
response = client.messages.create(
    model="claude-haiku-5-5",
    max_tokens=2048,
    tools=[{"type": "browser_toolset_20260801"}],
    messages=[{"role": "user", "content": "Open example.com and list the machines that are offline."}],
)
```

Before the router adds any other Opus, Sonnet, or Haiku ID for dashboard work, it should be checked against that list. The agent's own code operates the browser.